An audiobook production tool counts how many extra workers each job spins up. The count is higher than the number of helper agents the developer can name, and it climbs further on jobs that use a workflow.

The counter increments on `session.thread_created`, a Claude Managed Agents webhook (beta) that fires in more than one case. It fires when an additional agent called by the session's agent starts work, and also when the session's advisor is being consulted. It fires too for each thread of a workflow run.

Workflow run threads emit all three thread webhooks: `session.thread_created`, `session.thread_idled` and `session.thread_terminated`. They terminate when the server archives them, by the end of the run. The figure is therefore best labeled "threads opened", and a workflow thread's `session.thread_terminated` event can be normal cleanup and not a failure.